**Questions and answers: sign-ins and sessions in Claude for Government**

*How many active app sign-ins can a member have?*
Release 2026.09.04.1 set the limit at 6 in each app. Before that release the limit was 3, and all the Claude apps shared it.

*What happens on a seventh sign-in to the same app?*
One existing sign-in is signed out. Release 2026.09.04.1 made that the sign-in closest to expiring; until then, the oldest one was chosen.

*How high can "Session idle timeout" go, and who sets it?*
A tenant admin can set it up to 96 hours, which is 5,760 minutes. Release 2026.08.26.1 introduced that maximum and left the default at 24 hours.

*Our timeout got longer and nobody edited the setting. Why?*
Look for a tenant value above 24 hours that someone saved earlier. Such a value was ignored until release 2026.08.26.1, which began applying it, up to 96 hours. A tenant that had once saved 48 hours, for example, started getting 48 hours with that release.

*Does a screen reader report whether an emailed sign-in link worked?*
Yes. Release 2026.08.28.1 made the page that the link opens announce its result to screen readers.

*Did that release change anything similar after sign-in?*
It did, in the Admin Console. Actions such as revoking a key or saving seats began announcing their result, and keyboard focus began returning to the control the admin had used instead of being lost.